`search_contacts`, `list_orders` and `get_site_summary` are the read tools named in the Kajabi connector's listing in the Claude marketplace. According to that listing, these three tools help a Kajabi creator analyze their audience and their revenue without leaving Claude, so the analysis takes place in Claude itself.